**Case cards in the `claude plugin eval` HTML report**

A case card is the block that Claude Code's `claude plugin eval` report gives to each test case. It shows that case's with-plugin score and its own `Δ`, the with-plugin score minus the score without the plugin. A tick on the score bar marks the threshold. When a case's `Δ` is negative, its card gets a red left edge, which makes regressions stand out as you scroll.